**Q: I've heard that Travis Bryant at Anthropic got more out of scheduling his Claude Cowork call prep than out of the call-prep skill. Do I have that right?**

That's right. Bryant, Anthropic's Head of US Mid-Market GTM (go-to-market), uses a Claude Cowork skill that builds a customer brief before each meeting from BigQuery spend and Salesforce pipeline status. He says, "The scheduler was the bigger unlock than the skill itself." His reason is about memory: "Once prep stops being a slash command I have to remember and starts running on its own, I stop forgetting it." A slash command has to be invoked by the user, while a scheduled task runs itself.